In a classroom stock-market game, the price lookup tool is described in two words: "Gets price." Claude Sonnet 5.6 sometimes calls it without a ticker symbol, and the developer keeps adding repair code for each bad call.

On the Claude API, an invalid tool call usually means that Claude lacked the information needed to use the tool. The development-time remedy is a more detailed `description` in the tool definition. A second measure is strict tool use: `"strict": true` in the definition makes each completed call match `input_schema`, the JSON Schema for the tool's parameters.

```json
{
  "name": "get_stock_price",
  "description": "Retrieves the latest trade price in USD for a ticker symbol on a major US stock exchange. Use it when the user asks for a stock's current price.",
  "strict": true,
  "input_schema": {
    "type": "object",
    "properties": {
      "ticker": {
        "type": "string",
        "description": "The stock ticker symbol, e.g. AAPL for Apple Inc."
      }
    },
    "required": ["ticker"],
    "additionalProperties": false
  }
}
```